Claude Desktop's renamed-folder prompt, available on macOS 14 or later, displays two locations for a connected folder that has been renamed or moved. The new location comes first and the old location follows it. Check both of them before you respond. The two answers are **Keep connected**, which gives the session access at the new location, and **Not now**, which leaves that session without the folder until you connect it again.